**Q: Kanban from emails in the email agent demo: how is it laid out?**

That is the Task Board example in the demo's UI State and Components Specification (anthropics/claude-agent-sdk-demos), which describes a design and not confirmed shipped behavior. Its state ID is `task_board`, and it starts as:

```typescript
{ tasks: [], columns: { todo: [], in_progress: [], done: [] } }
```

The same state can appear as a drag-and-drop Kanban board (`task-kanban.tsx`), an Eisenhower matrix (`task-priority-matrix.tsx`) or a Gantt-style timeline (`task-timeline.tsx`). The listener `task-extractor-listener.ts` pulls tasks out of emails that contain action items. Four actions cover edits: `create-task.ts` creates a task, `update-task-status.ts` moves it between columns, `set-task-priority.ts` changes priority, and `complete-task.ts` marks it done.